# Design Note: One File Lister for Three Cloud Platforms

Our tool calls List Files (`GET /v1/files`), the Claude API method that returns file metadata, on Claude Platform on AWS, Google Cloud (Anthropic managed) and Microsoft Foundry. The URL and the authentication differ on each, so every platform gets its own request builder.

**Claude Platform on AWS.** The host is regional, the request is signed with SigV4, and the workspace travels in a header:

```bash
curl https://aws-external-anthropic.$AWS_REGION.api.aws/v1/files \
    -H 'anthropic-version: 2026-10-21' \
    --aws-sigv4 "aws:amz:$AWS_REGION:aws-external-anthropic" \
    --user "$AWS_ACCESS_KEY_ID:$AWS_SECRET_ACCESS_KEY" \
    -H "x-amz-security-token: $AWS_SESSION_TOKEN" \
    -H "anthropic-workspace-id: $ANTHROPIC_AWS_WORKSPACE_ID"
```

**Google Cloud, Anthropic managed.** The project and the workspace are both part of the path, and `gcloud` supplies the bearer token:

```bash
curl https://claude.googleapis.com/v1/projects/$ANTHROPIC_GOOGLE_CLOUD_PROJECT/locations/global/workspaces/$ANTHROPIC_GOOGLE_CLOUD_WORKSPACE_ID/invoke/v1/files \
    -H 'anthropic-version: 2026-10-21' \
    -H "Authorization: Bearer $(gcloud auth application-default print-access-token)"
```

**Microsoft Foundry.** The resource name forms the subdomain, and the key goes in an `api-key` header:

```bash
curl https://$ANTHROPIC_FOUNDRY_RESOURCE.services.ai.azure.com/anthropic/v1/files \
    -H 'anthropic-version: 2026-10-21' \
    -H "api-key: $ANTHROPIC_FOUNDRY_API_KEY"
```

**Shared and separate parts.** List Files defines two optional headers, `anthropic-version` and `anthropic-workspace-id`. All three requests send `anthropic-version: 2026-10-21`, so the tool sets it in common code. Only the AWS request above sends `anthropic-workspace-id`, so that header belongs to the AWS builder. The Google Cloud builder places its workspace ID in the URL after `workspaces/`, and the Foundry request contains no workspace value.